The concurrent upstream request limit of a Claude apps gateway caps how many requests one replica sends at the same time to its upstreams, the providers that serve the requests. The default is 256, and it applies to each replica separately. A streaming response holds its place against the limit until the stream ends, so a long stream occupies a slot for its whole duration and not only until the first bytes arrive.